**Q: Can my Claude API federation rule match on just the audience? Or maybe `subject_prefix: "*"` to keep things loose?**

Neither is enough. The `match` object lists the conditions that the verified JWT must satisfy, and it has to include at least one of `subject_prefix`, `claims` or `condition`. Three things don't count toward that minimum:

- `audience` by itself
- a wildcard-only `subject_prefix` such as `*`
- an `iss` entry in `claims` that equals the issuer's own `issuer_url`

If you fill in several matcher fields, all of them must pass for the rule to apply. The following `match` requires both the subject prefix and the claim:

```json
"match": {
  "subject_prefix": "repo:my-org/*",
  "claims": {"event_name": "push"}
}
```